Claude Haiku 5.5, like Claude Opus 5 and Claude Sonnet 5.5, limits effort in the Claude API when thinking is off. The `xhigh` and `max` levels of `output_config.effort` are unsupported in that state, and asking for either returns a 400 `invalid_request_error`:

```text
output_config.effort '{level}' is not supported when thinking is disabled on this model. Use effort 'high' or below, or enable thinking.
```

"Thinking off" means `"disabled"` on Claude Haiku 5.5 and Claude Opus 5, and `"between_tools"` on Claude Sonnet 5.5.